Silent invalidators are code patterns that break Claude API prompt caching without raising an error, and several can be found with a text search. In any code that feeds the prompt prefix, grep for:

- clock calls: `datetime.now()`, `Date.now()`, `time.time()`
- ID generators: `uuid4()`, `crypto.randomUUID()`
- request IDs

Caching matches on the exact prefix. A timestamp in the system prompt changes that prefix on every request, and a unique ID early in the content makes every request unique in the same way.